General plant setup and commercial rates have different readers in Claude for Manufacturing, and the plugin stores them separately. Skills that price work follow `shared/secret-config.md` and read a Markdown file at `rates_path`, held on a private page titled `Plant rates: <company>`; that file is the `## Plant rates` block. All skills, at run time, read another Markdown file at `profile_path` (found through `plant_setup.py find`), held on a private page titled `Plant setup: <company>`; that one is the `## Plant context` block. Together the pair forms the config profile.